Aiko automates two chores for her game studio: a nightly lint sweep and a review of each new pull request. She wonders which version of the code each one will actually see, since the team's active work lives on a branch named `develop`.

Both chores are Claude Code cloud scheduled tasks (research preview). On every run, each repository added to a task is cloned, and Claude starts from the repository's default branch unless the prompt specifies otherwise. For the nightly sweep, Aiko writes in the prompt that Claude should work from `develop`.

The review task behaves differently. When a GitHub pull request event triggers a run and the pull request's repository is the task's first repository, that repository starts from the pull request's head commit instead of the default branch. Aiko therefore makes the reviewed repository the first one in the task.